**`mcp_server_url` on a vault credential**

`mcp_server_url` is the field of a vault credential that refers to the MCP server the credential is for. In Claude Managed Agents (beta), it is matched against `mcp_servers[].url`, the address in the agent's server declaration. The two values need to refer to the same server. Confirm that they do whenever an agent has declared a server and its MCP calls still fail to authenticate.